An orchestra's lone systems developer wants Claude to look up rehearsal schedules kept on an in-house server. To save time, she plans to borrow the signer that already vouches for the office VPN, or one issued beneath it.

The connection is an MCP tunnel in Claude Enterprise, and neither shortcut fits. A certificate authority (CA) that she brings must be a private, self-signed root, and it must be dedicated to the tunnel. The VPN signer has another job, so it fails on use. A signer issued beneath it is an intermediate CA, which fails on type: it uploads without an error, but each request fails when the tunnel has no other CA. A publicly trusted root also misses the type requirement, and Anthropic refuses it. She creates a new self-signed root for the tunnel alone, with ECDSA P-384 as recommended for a new CA.